**Getting Claude Opus 5.6 to use a tool without forcing the call**

Claude Opus 5.6 doesn't accept forced tool calls on the Claude API, so the prompt has to carry the instruction. Write when the tool applies, for example: "Call get_weather when I ask about current weather." An instruction like this isn't a guarantee, and the model might reply directly. Your code should therefore look through the response's `content` for a `tool_use` block before assuming a call happened. On this and other models that reject forcing, leave `tool_choice` at `auto`:

```json
{ "tool_choice": { "type": "auto" } }
```